**Q: We install Claude Code on our SSH hosts ourselves. What version did Claude Desktop v19.9903.1 need there?**

Claude Desktop v19.9903.1 (2026-12-10) bundled Claude Code 2.1.345 and required that same version on SSH hosts. Administrators had to act in any of three situations: they installed Claude Code on SSH hosts themselves, they served it from their own mirror, or they started their own copy through a launcher. Yours is the first of those. In each case, 2.1.345 had to be added before computers updated to v19.9903.1, or those computers might not reach SSH sessions on the hosts. The SSH helper version for that release was b64ef881a84fdc08c3d2de36e2d39269e388a0bd, the same one that v19.9903.0 listed.